**Is it safe to cache an approval forever?**

*Experienced integrator:* I store `approved = true` the first time an end customer's Claude API user profile shows zero data retention (ZDR) as active. I never look again, assuming failed requests would alert me.

*Answer:* Both assumptions are mistaken. Anthropic can withdraw an end customer's ZDR approval, and a request sent through the wrong workspace returns no error. Check each status on a schedule by retrieving the profile by ID, shown here in Python:

```python
client = anthropic.Anthropic()

profile = client.user_profiles.retrieve(profile_id)

print(profile.programs)
```

Send no beta whose name starts with `user-profiles-`. When `programs.efs.features.data_retention_exemption.status` is no longer `active`, move that customer's requests back to the workspace with 30-day retention.